**Fewer images means fewer tokens, so pruning screenshots always saves money, right?**

Not when prompt caching is in play. The README of Anthropic's computer-use-best-practices quickstart argues that pruning is worthwhile only if it actually prevents a server-side summarization. Carrying an already-cached screenshot for another turn costs almost nothing, while dropping it forces a re-cache of everything that sat after it. By the README's estimate, the saving repays that invalidation only after the image would otherwise have been read on the order of ten more times. The price of a cache read differs by model.

On short, screenshot-light tasks that never approach the summarization trigger, the README concludes that not pruning at all is cheapest: you pay the small cache-read cost of the extra images and avoid both disruptions.